**Design note: an internal wrapper around refused Claude API requests**

Several teams call the Claude API through a shared library, and this note sets out how that library should deal with refusals and with server-side fallback, which is requested through the `fallbacks` field.

**Expose the refusal category.** The wrapper passes the category value through to callers unchanged. Claude Platform defines, value by value, the scope of the category, the models that return it and the way to handle it. Collapsing all values into one generic error would discard the key that callers need to find that guidance.

**Keep model choice and request changes together.** A fallback model takes over a request after a refusal. The fallback models reference names the models that can fill this role and states what must change in the request at the handover. The wrapper's configuration stores each permitted fallback model next to its required request changes, so that neither is edited without the other.

**Review feature combinations.** Callers will combine fallback with other platform features. How `fallbacks` behaves with other features is documented for server-side fallback requests, and the wrapper supports a combination only after a maintainer has checked it there.

**Handle both response styles.** The library offers streaming and non-streaming calls. What a response holds after a server-side fallback is specified for each, so both code paths get their own tests.

**Own the next turn.** Claude Platform has rules for what goes back to the API on the turn after a server-side fallback. The wrapper assembles that history itself, which spares each team from reimplementing the rules.